With the effort parameter, a single Claude model can produce thorough responses for some requests and token-efficient ones for others. The setting influences three kinds of output: text responses and explanations, tool calls along with their function arguments, and thinking whenever thinking is active. Since it covers every output token, effort functions whether thinking is on or off. One visible result of lowering it is that Claude calls tools less often and keeps those calls terser.